**I figured the `agent` field in a create-session response just echoes the ID I sent. And do I need to null-check `execution_identity`?**

The response holds more than an ID. `POST /v1/sessions` in the beta Claude API returns a Managed Agents session object with `type: "session"` and an `id`. Its `agent` field is the resolved agent definition, a snapshot of the agent taken at session creation time.

A null check on `agent.execution_identity` is unnecessary, because the field is always present. It records the execution principal snapshotted from the agent when the session was created. When runs carry no customer-named principal, its value is:

```json
{"type": "service_account"}
```